**Q: My test for a Claude Code mod throws an error naming an event. My guess is that nothing in my test answers that event. Plausible?**

Yes. A test for a mod (a hooks-based Claude Code plugin) imports from the testing kit and receives the engine's own `$` and a plugin's `on`. Each call on `$` runs through every hook of the mod as it ships. Hooks you register with `on` sit beneath the mod, with nothing beneath them, so a call they leave unanswered throws and names its event. `ui.render` does answer, with the node Claude Code draws.

```ts
import { describe, expect, mock, test, tier } from 'claude-code/testing'
```

Inside the test, answer the missing event with a hook like this one:

```ts
on('session.start', ($, e) => ({ cwd: e.cwd }))
```